# Comparing the Credentials Used by the Zoom Plugin's Scribe Skill

Three kinds of credential appear in the environment-variable reference for the scribe skill, part of the partner-built Zoom plugin in Anthropic's `knowledge-work-plugins` GitHub repository. They differ in purpose and in how strictly they are required.

| Credential | Variables | Purpose | Requirement |
|---|---|---|---|
| Build-platform | `ZOOM_API_KEY`, `ZOOM_API_SECRET` | JWT authentication | Required |
| AWS key pair | `AWS_ACCESS_KEY_ID`, `AWS_SECRET_ACCESS_KEY` | Batch/S3 jobs | If not using pre-signed access |
| AWS token | `AWS_SESSION_TOKEN` | Temporary credential token | Often, for batch |
| Webhook | `WEBHOOK_SECRET` | Verifying Zoom callback signatures | Optional but recommended |

**Build-platform credentials** serve JWT (JSON Web Token) authentication. The issuer key in `ZOOM_API_KEY` fills the token's `iss` claim, while the secret in `ZOOM_API_SECRET` is the signing secret for `HS256` JWT generation. Developers find both in the Zoom developer portal, on the Build app credential page.

**AWS credentials** are conditional rather than always needed. The access key ID and secret access key are required for batch work when pre-signed access is not in use, and the session token is often required. These values come from AWS IAM or are temporary credentials issued by STS.

**The webhook secret** is an HMAC secret, meaning a key used to check message signatures.

`ZOOM_API_SECRET` and `WEBHOOK_SECRET` both involve signatures but do different jobs. The first is used when generating a JWT and is mandatory for JWT authentication. The second is used to verify the signatures on callbacks from Zoom, and the reference recommends it without requiring it.